**The `text` block that follows an image**

A `text` block carries the instruction that tells Claude what to do with a picture in a Claude API request. In the Claude Cookbook image tutorial (March 3, 2024), which uses the Anthropic Python SDK, this block is the second item in the user message's `content` list, placed after the image block. Here `IMAGE_DATA` is the base64-encoded JPEG string.

```python
"content": [
    {
        "type": "image",
        "source": {"type": "base64", "media_type": "image/jpeg", "data": IMAGE_DATA},
    },
    {"type": "text", "text": "Describe this image in two sentences."},
]
```